**If one service of ours starts passing `thread`, do the rest of our Claude calls lose their ZDR status? And does the thread get saved to disk?**

No on both counts. Using message threads (`/v1/messages` with `thread`) does not affect your use of other Claude API features that are eligible for zero data retention (ZDR). The thread's contents, which are the conversation, system prompt and tools, are held in memory, encrypted under a server-managed key, and never written to durable storage. They are deleted no more than 1 hour after the thread's last use.

Message threads themselves are still eligible for neither ZDR nor HIPAA readiness. Under Legacy ZDR and the beta Enterprise Frontier Safeguards arrangement (EFS ZDR), the API also blocks some requests that include `thread`.